**`inference.model_id_prefix`: selecting a Bedrock profile family**

`inference.model_id_prefix` changes which family of Amazon Bedrock inference profiles a self-hosted Claude Managed Agents server addresses. Unset, the server places `us.anthropic.` in front of each model ID, naming a cross-region inference profile. A companion setting, `inference.model_id_overrides`, maps a single Claude API model ID. Both appear here:

```yaml
inference:
  provider: bedrock
  region: us-east-1
  model_id_prefix: global.anthropic.
  model_id_overrides:
    claude-opus-5-6: us.anthropic.claude-opus-5-6
```